On a whiteboard at an AI model marketplace, a team lead wants a short list of everything needed for Anthropic to tell buyers' Claude API traffic apart. The marketplace also intends to offer buyers zero data retention (ZDR).

The feature is user profiles, and the buyers are end customers. Setup has three steps:

1. Create a user profile for each end customer, and send its ID on every request made for them.
2. Check that end customers' requests carry a user profile ID.
3. If you offer end customers ZDR in promptable offerings on certain models, accept terms that cover their traffic. Then check which end customers are eligible and split your traffic into workspaces.

Step 3 applies only under that condition, and it can start before the first two are finished, so the lead can assign it in parallel.